When the question is how healthy a customer account is, Claude Cowork has a ready-made skill that answers it with a score. The score draws on how the customer uses the product, the support tickets on the account, its NPS results and its success plan. That skill is /pipeline-review, and it becomes available by adding the Sales plugin to Cowork.